`chat_channel:read:admin`, described as "View all users' team chat channels", is a Zoom classic OAuth scope. Compared with `chat_channel:read` in the Zoom plugin's reference in Anthropic's knowledge-work-plugins repository, it adds four APIs: List channel activity logs, List channel members (Groups), List account's public channels, and Get retention policy of a channel. It is not a full superset, because List the members of a mention group is missing from its list.